Counter staff at a camera rental shop will ask questions about 20-page equipment manuals, and the developer needs a token figure per manual. Her first guess covers the words only, and she also wonders whether a newer model would spend more on the photos.

With PDF support on the Claude API, each page costs tokens twice. The extracted text typically takes 1,500–3,000 tokens per page, depending on how dense the content is. The image made from the page takes at most 1,568 visual tokens.

For 20 pages, that means roughly 30,000–60,000 text tokens plus up to 31,360 visual tokens. Switching models does not raise the image ceiling. The 1,568 cap applies on every model, because the API fits page images within the Standard resolution tier's limits. The text range is typical, while the image figure is a maximum.